**Estimating a migration: for computer use on Claude Opus 5.6, is it just a renamed tool string or real code work?**

That depends on your starting model. Every Claude Opus 5.6 request that uses computer use must declare the `computer_toolset_20260801` toolset, and declaring an earlier tool version can return a 400 error. That part holds for everyone.

Budget more time if your code comes from Claude Opus 5, 4.8, 4.7, 4.6, 4.5 or 4.1, or from Claude Sonnet 5. For those starting models, the toolset also changes your agent loop, so editing the declaration and the model ID isn't the whole job. Plan to update the loop in the same migration.